Partway through a turn, an agent's working model pauses, a more capable model is shown the conversation up to that moment, and its guidance lands exactly where the working model stopped. The working model then keeps sampling with the advice in hand. Application code does not move the context or insert the reply, because the platform does both. In Claude Managed Agents, which runs under the `managed-agents-2026-04-01` beta header, this sequence is what happens when the working model calls its advisor.